`str_replace`, a command of Claude's text editor tool on the Claude API, involves one step by Claude and three by the application. A model such as claude-opus-5-6 constructs a properly formatted tool use request with the old text and its replacement. The application extracts the file path, old text and new text, performs the replacement and returns the results. The old text must match exactly, including whitespace and indentation.

```json
{
  "type": "tool_use",
  "id": "toolu_01A09q90qw90lq917835lq9",
  "name": "str_replace_based_edit_tool",
  "input": {
    "command": "str_replace",
    "path": "primes.py",
    "old_str": "for num in range(2, limit + 1)",
    "new_str": "for num in range(2, limit + 1):"
  }
}
```